**Q: Our client summarizes old turns in the background and keeps the last few verbatim. Can we make that safe for Claude Fable 5.1's thinking blocks just by restructuring how we append messages?**

Not by restructuring alone. On Claude API models with preserved thinking, such as Claude Fable 5.1, each thinking block's signature is checked against the system prompt, tools and messages that preceded it. An append-only form is a version of an edit that leaves everything already sent unchanged. Keep-tail compaction and background compaction have no natural append-only form unless you use the `compact-2026-09-04` beta, which provides on-demand compaction. Check that the beta is available for your model and platform. Without it, measure how much reasoning the scheme loses and set `prefix_mismatch_behavior` deliberately.